**Review of a draft HIPAA rollout plan for Claude Enterprise**

*Draft: "Legal will mark up the self-serve Business Associate Agreement (BAA) and return a signed copy."*
Remove this item. The BAA in the self-serve flow is a standard agreement that can't be modified. It is click-to-accept, so an eligible Enterprise organization has no separate document to sign and no sales or legal cycle. Clicking "Accept and Enable HIPAA" constitutes acceptance.

*Draft: "Try HIPAA for two weeks and switch it off if staff object."*
This won't work. After HIPAA is enabled and the BAA is accepted, the change can't be reversed from organization settings.

*Draft: "Current settings and files carry over."*
Enabling HIPAA resets certain settings across the organization to defaults, as detailed in the onboarding modal and the Implementation Guide. Some files may also be unavailable afterward. Add a task before enablement for members to save what they need from chats, Cowork tasks, and Claude Code cloud sessions.

*Draft: "Build the list of covered features from memory."*
Use the Implementation Guide for HIPAA Entities on the Anthropic Trust Center. It is the authoritative source for each feature's status and holds the implementation requirements and technical specifications. Viewing it takes an access request, approved automatically for domains that match existing customer accounts.

*Draft: "Apply the HIPAA configuration for Claude Code and Cowork, and keep using cloud sessions."*
These two goals conflict. Once the Primary Owner applies that configuration, currently offered only to organizations with an Anthropic account team, the BAA covers local mode: Claude Code in the terminal and the Code tab of Claude Desktop, and Cowork in Claude Desktop. Cloud features such as Claude Code cloud sessions, Claude Code Remote Control, and Cowork in the cloud aren't available, and the Primary Owner can't remove the configuration.